To drive a desktop task with Claude, a program must repeatedly request a response, append it as an assistant turn, execute the actions sequentially, and send every result in a single user message. It returns the conversation once a turn yields no results. With the Python SDK and the computer use toolset, that cycle is the `sampling_loop` function below; `process_tool_calls` stands for the application's own helper that performs the actions and collects their results.

```python
client = anthropic.Anthropic()
TOOLS = [{"type": "computer_toolset_20260801"}]

def sampling_loop(model, messages, max_iterations=10):
    for _ in range(max_iterations):
        response = client.messages.create(
            model=model, max_tokens=4096, messages=messages, tools=TOOLS
        )
        messages.append({"role": "assistant", "content": response.content})
        tool_results = process_tool_calls(response)
        if not tool_results:
            return messages  # task complete
        messages.append({"role": "user", "content": tool_results})
    return messages
```